Entry settings in client-side fallback are values attached to one model in the fallback list, meant for the retry on that model. The feature is beta Claude SDK middleware that retries refused requests. On a streamed request, the TypeScript, C#, Java and Ruby SDKs apply just `model` and `speed` from an entry and ignore its other settings. Two workarounds exist: set the value on the request itself, or turn streaming off for that request.